A rollback of self-hosted Claude Managed Agents on Kubernetes depends on the dispatcher and servers staying down after they are scaled to zero. A deployment management tool can defeat that by bringing them back and undoing manual edits. Operators who use such a tool, Argo CD for example, disable its automated sync. Re-enabling waits until the system is fully running and the source that the tool deploys from reflects the release actually deployed.